Rafael, a data engineer, asks Claude in a Slack channel to read from the team's Google Cloud project. An admin has already hooked the project up, but the request comes back with HTTP 403: "request blocked: Google (gcp) credentials aren't enabled for this organization". Rafael starts rereading IAM permissions, assuming someone made a typo.

In Claude Tag, this reason points elsewhere. A Google Cloud identity, one kind of connection made through **Federated agent access**, is connected in a bundle, but Google Cloud federation is off for the organization. The "request blocked" wording marks a deliberate refusal, so asking Claude to try again won't change the result.

The fix is to contact the organization's Anthropic account team. Rafael passes the exact error text to his admin, who raises it with that team.